Mei fixed the server that receives her nonprofit's traces, but the API had already disabled the export, and running her usual Terraform apply left it off. This is expected with the public beta Anthropic Terraform provider: Terraform does not change the `state` of a telemetry destination, the attribute that says whether it receives deliveries.

To enable a destination again after the API disables it, Mei uses the Console or the API.

A second route exists but carries a risk. `terraform apply -replace` also gives an enabled destination, but it deletes the old one first. If the API refuses the new destination, export stops. After enabling the destination through the Console or the API, Mei can read `state` through the `anthropic_beta_telemetry_destinations` data source to confirm the result.